Twice a year, the operations team at a vending-machine restocking company refreshes its encryption keys with a script that creates a brand-new key, points each service at it and retires the old one. The developer of their route-notes assistant wonders how that script should treat the key Anthropic uses for the assistant's workspace.

That key is a customer-managed key (CMEK): one the company holds in its own key management service and has attached to a Claude Platform workspace. The script's pattern doesn't work here, because attaching is permanent. The key can't be detached or swapped for another.

Rotating the key material within the same key is the one supported change, and it needs no edits in the Claude Console. If the team truly wants a different key on Claude Platform, the developer creates a new workspace with the new key and moves the assistant's traffic to it.